**`setup.extraVolumes` and `setup.extraVolumeMounts` for an outside identity token**

`setup.extraVolumes` and `setup.extraVolumeMounts` mount an OIDC token from another identity provider, such as SPIFFE, Vault or a cloud-SDK sidecar, for the setup component of Anthropic's MCP tunnel Helm chart. That component authenticates to the Tunnels API through Workload Identity Federation and by default uses a Kubernetes ServiceAccount token that the chart projects. After mounting the replacement, set `api.wif.tokenFile` to the mount path. The chart copies that path into `ANTHROPIC_IDENTITY_TOKEN_FILE`, and setup reads the token from there. MCP tunnels on Claude Platform are in research preview.